Which open stretches of chromatin might be controlling which genes? A gene regulation researcher asks this after training a joint model on paired single-cell data. The MultiVI reference in the scvi-tools skill of the bio-research plugin describes peak-to-gene linking as a way to identify such regulatory relationships. The idea is to correlate the accessibility of ATAC peaks with gene expression, for peaks that lie near gene promoters. The correlation works on imputed values drawn from the trained MULTIVI model, one call per modality:

```python
rna_imputed = model.get_normalized_expression()
atac_imputed = model.get_accessibility_estimates()
```

`get_normalized_expression()` supplies the RNA values and `get_accessibility_estimates()` supplies the ATAC values. Deciding which peaks are near which promoters requires genomic coordinates.